An IAM policy that grants `roles/claude.viewer`, `roles/claude.user` or `roles/claude.admin` gives access to the Google Cloud offering in which Anthropic operates the Claude API. To manage that offering, start in the Google Cloud console and open the Claude Console (`platform.claude.com`) from there. Within the Google Cloud console the label to look for is **Anthropic managed**, and the full name is Claude Models on Google Cloud (Anthropic managed).